**Q: I keep several repos under one `projects` folder. How do I start a Claude Code background session in just one of them?**

There are three ways. The first two use agent view, the research-preview screen opened with `claude agents` that manages background sessions.

1. Open `claude agents` inside the repository you want, since new sessions run where the view was opened.
2. Open `claude agents` in the parent folder and mention the child repository in your prompt with `@<repo>`, for example `@billing fix the flaky test`.
3. Skip the view and start the session from your shell:

```bash
cd billing
claude --bg "fix the flaky test"
```

With your layout, the second option lets one view opened in `projects` dispatch into the Git repositories one level below it.